A game developer counted four stopped actions one after another in her Claude Code session and expected to be asked for approval after the third. Instead, auto mode carried on without pausing, and she suspected the counter was broken.

The explanation can lie in which denials count. Claude Code's auto mode uses a classifier model to review actions, and it pauses to prompt the user after the classifier blocks 3 actions in a row or 20 in total. A denial that happens because a safety check separate from auto mode refused the classifier's own request is not counted toward either threshold. In that situation the classifier never gave a verdict; Claude Code still blocks the action, and it also leaves it off the **Recently blocked** tab in `/permissions`. If her stopped actions were of this kind, they added nothing to the 3-in-a-row or 20-total counts.